A client keeps asking about interest rates, and her advisor, Grace, would like outside reading behind her talking points. The `/pre-meeting` skill in Anthropic's Claude for Financial Advisors plugin takes outside content only from a connected, vetted provider, for example Capital Group or BlackRock, cited to what that provider returned in the run. Claude is not to use articles, analyst notes, studies or links from its own web searches or from memory. The skill's reason is that unverified content that sways a client's decision is a liability.

Grace has no such provider connected, so rates appear as a plain-English discussion point with nothing outside cited. If she asks for articles, the skill has Claude search as she asked and say plainly in chat that no vetted research provider is connected, so the results are from the web and not vetted.